# Quiz with answers: tuning thinking on Claude Sonnet 5.5

All questions concern Claude Sonnet 5.5 on the Claude API. Adaptive thinking lets the model think before answering, `between_tools` removes up-front thinking, and effort sets how much the model thinks.

**1. Under adaptive thinking with structured outputs (schema-matching JSON), which effort level is most accurate on tasks with a few steps of working out?**
`xhigh`, even with no added instruction. `high` gets close when the system prompt ends with `Think the problem through before you answer.`, at a modest output-token increase. The same line at `low` or `medium` raises accuracy without reaching the `high` result and adds more tokens.

**2. Does `xhigh` with adaptive thinking always use more output tokens than `high` on these tasks?**
No. It does with structured outputs. When JSON is requested in the prompt, the total stays about equal, since working that appeared in the response text moves into thinking. The JSON then nearly always comes back alone.

**3. A colleague proposes one request for the answer and another for the JSON. What did testing show?**
Answer accuracy and JSON compliance were both high. Cost and latency were very high.

**4. XML tags appear in visible output under `between_tools`. Which prompt text should be checked?**
Any instruction telling the model not to think. It makes internal XML tags in visible output more likely and should be removed.

**5. Can an agent on `between_tools` discard `thinking` blocks from its history?**
It should return them unchanged with the rest of the assistant turn. Notes between tool calls that exceed a sentence or two arrive as `thinking` blocks holding a summary, and a returned block gives the model the full note.